A portfolio associate, short on time, has a tidy draft rebalance plan on screen and is tempted to act on it as it stands. The disclosure for Claude for Financial Advisors warns against that. It says outputs are generated by AI in response to user prompts and may contain errors, omissions, inaccuracies, or incomplete or outdated information. They must be independently reviewed and may not be relied upon as the sole basis for any investment, trading, lending, underwriting, compliance, supervisory or customer-related decision. The disclosure also states that no output constitutes investment, legal, tax, accounting, regulatory, compliance or other professional advice. An output is likewise not a recommendation, a suitability or fiduciary determination, a credit or underwriting decision, or an offer or solicitation.